**Q: Can I just read the first content block to get the label in the Claude Cookbook's RAG classifier (Python SDK)?**

The guide avoids that, because a thinking block may precede the text. The retrieval-augmented (RAG) classifiers in "Classification with Claude" join only the text blocks and take whatever follows `<category>`. The prompt asks for the label between category tags, and the stop sequence ends generation after the label, trimming the closing tag.

```python
MODEL = "claude-haiku-5-5"
response = client.messages.create(
    messages=[{"role": "user", "content": prompt}],
    stop_sequences=["</category>"],
    max_tokens=4096,
    model=MODEL,
)
text = "".join(b.text for b in response.content if b.type == "text")
label = text.split("<category>")[-1].strip()
```

Here `client` is an `anthropic.Anthropic` instance. The call sets no sampling options, since Claude Haiku 5.5 does not accept `temperature`, `top_p` or `top_k`.